An administrator looking for where access security and billing are set for Claude on Microsoft Foundry and a developer looking for what the API calls reach are looking at different layers. The developer's requests go to model instances, which Foundry calls deployments. The administrator's settings belong one level up, on the container that holds one or more of those deployments, which Foundry calls the resource.